Three Opus, three Sonnet and two Haiku: that is the shortlist for a workload that needs Claude hosted on Azure in Microsoft Foundry. Each of the eight is available hosted on Anthropic too. By default deployment name, they are:

- Opus: `claude-opus-5-5`, `claude-opus-5`, `claude-opus-4-8`
- Sonnet: `claude-sonnet-5-6`, `claude-sonnet-5-5`, `claude-sonnet-5`
- Haiku: `claude-haiku-5-5`, `claude-haiku-4-5`

A model missing from this list runs on Foundry only on Anthropic infrastructure.